**Where does my JSON schema dict go now?**

On the `anthropic` Python SDK 0.x I passed `output_format={"type": "json_schema", ...}` for structured output. I also set `effort` through `output_config`. What's the 1.x form?

**Answer:** A raw dict or TypedDict moves under the `format` key of `output_config`. Here `Order` is a Pydantic model:

```python
# 0.x
client.beta.messages.create(..., output_format={"type": "json_schema", "schema": Order.model_json_schema()})

# 1.x
client.beta.messages.create(..., output_config={"format": {"type": "json_schema", "schema": Order.model_json_schema()}})
```

Since you already pass `output_config`, merge the two: add `"format"` to that same dict next to `effort`, leaving the existing key in place.